**A piped body that vanishes, sometimes loudly and sometimes not**

Two symptoms point to one cause when a running command feeds the `ant` CLI, Anthropic's shell client for the Claude API. One is a `Required flag` error for a field that the body was meant to supply. The other is a request that goes out without the body and with no warning, which happens when no required field is missing. Both come from timing: `ant` looks at stdin a single time, waits no more than 10 ms, and skips it entirely if it is still empty. Pipes (`cmd | ant ...`) and process substitution (`ant ... < <(cmd)`) are the forms exposed to this.